**Different runtimes, same node marking on Amazon and Azure**

On AKS, the nodes that host self-hosted Claude Managed Agents sandboxes come from a pool with Pod Sandboxing, and the chart deserves a trial on the cluster before real agent work begins. On Amazon EKS, they come from a node group with gVisor's `runsc` registered in containerd under the handler name `runsc`, to which the chart attaches the `gvisor` RuntimeClass. One step is identical on both clouds: label the nodes `cma.anthropic.com/sandbox-node=true` and taint them `cma.anthropic.com/sandbox-node=true:NoSchedule`.